**Updating access after a team reshuffle**

After a reorganization at his architecture studio, which uses Claude's Team plan, Ibrahim needs to tidy a project he created. One colleague has moved to other work, another now maintains the files, and Ibrahim has lost track of who was invited.

The project's sharing menu covers all three jobs. Project sharing is a Team and Enterprise feature, unless an admin has turned it off.

- **Seeing who has access:** the menu lists every current member with their permission level, either "Can view" or "Can edit."
- **Changing a role:** Ibrahim opens the menu and selects a new role for the member, moving the new maintainer to "Can edit."
- **Removing someone:** the project creator clicks the member's current role and selects "Remove access." Ibrahim created this project, so he does this for the colleague who moved on.